The runtime context detection pattern in the partner-built Zoom plugin (Anthropic's knowledge-work-plugins repository) imports `zoomSdk` from `@zoom/appssdk`, calls `config()` with a capabilities list and switches on `config.runningContext`, which names the Zoom client surface hosting the Zoom App. It starts a meeting, dashboard or Layers UI accordingly, with a fallback UI by default.

```javascript
import zoomSdk from '@zoom/appssdk';

async function init() {
  const config = await zoomSdk.config({
    capabilities: [
      'getMeetingContext', 'getUserContext', 'getRunningContext',
      'connect', 'postMessage', 'onConnect', 'onMessage',
      'shareApp', 'runRenderingContext'
    ],
    version: '0.16'
  });

  switch (config.runningContext) {
    case 'inMeeting':
    case 'inWebinar':
      initMeetingUI();
      break;
    case 'inMainClient':
      initDashboardUI();
      break;
    case 'inImmersive':
    case 'inCamera':
      initLayersUI();
      break;
    default:
      initFallbackUI();
  }
}
```